**Which call flushes Claude's prompt cache? Also, how long do entries stick around if I leave them?**

No such call exists: Claude API prompt caching offers no way to clear the cache manually. Cached prefixes expire on their own after a minimum of 5 minutes of inactivity.

Those 5 minutes are the default minimum lifetime, known as the TTL (time to live). Each use of the cached content refreshes it, so a prefix that your application keeps reading at short intervals stays alive instead of expiring 5 minutes after it was first written. For workloads where 5 minutes is too short, Anthropic also offers a 1-hour cache TTL.